**A truncated ID that looked like success**

An operator of a comic book lettering assistant pasted a shortened identifier into the offboarding script. The script reported no error, yet the publisher was still being charged the next morning.

The script calls `https://auth.claude.com/v1/oauth/revoke`, which ends Linked billing connections in Claude Platform OAuth (beta). Its response lists the connections it ended in `revoked_connection_ids`. An empty list means it found none to end, usually because the connection had already ended or the ID was unknown. That makes a request that sends `connection_id` safe to repeat, but an empty list doesn't prove the unlink happened.

To confirm, call `GET /v1/user_profiles/{id}` as your operator service account, with your client ID in `oauth_app_id` and the `user-profiles-search-2026-08-30` beta header. A `connection_status.type` of `disconnected` means the profile's connections have ended, while `connected` means one is still active.